# Design note: one Claude Code job per task in GitLab CI/CD

**Context.** The team uses Claude Code for GitLab CI/CD, which is in beta and maintained by GitLab, for reviews, implementations and refactors.

**Decision.** The pipeline has a separate job for each task. Claude's behavior in this integration is customized in two primary ways, through a `CLAUDE.md` file and through custom prompts passed with `-p`. Task-specific instructions go in the prompts, and different jobs can carry different prompts. Project rules stay in `CLAUDE.md`.

```yaml
claude-review:
  stage: ai
  script:
    - claude -p "Review this MR"

claude-implement:
  stage: ai
  script:
    - >
      claude
      -p "Task: ${AI_FLOW_INPUT:-'Review and update code as requested'}"
```

The excerpt leaves out the image, rules, installation and tool settings. The review job has a fixed prompt. The implementation job builds its prompt from `AI_FLOW_INPUT` and falls back to a default instruction when that variable is empty.

**Risk: too little context.** A job that can't write comments or open merge requests (MRs) may not know enough about where it is working. In that case the team confirms that the job runs in the context of the MR, or that the `AI_FLOW_*` variables give it enough context.

**Risk: version differences.** The exact flags and parameters may vary with the version of `@anthropic-ai/claude-code`. Before adding a flag to any of these jobs, the team runs `claude --help` in the job to see which options are supported there.